Two conditions apply when a user puts personal data into a prompt, according to a notice on a Claude marketplace plugin page. The user should add no more than what is necessary, and should add it only when they hold the right to use that data. This guidance comes from the listing for Adobe CX Enterprise Coworker.